**Q: We're designing a data-analysis feature where Claude runs code on uploaded spreadsheets. The Messages API supports Linked billing, so I figured the customer could pay for all of it. Correct?**

Only partly. The Messages API (`/v1/messages`) can bill a customer through Linked billing, the beta feature that charges usage to the customer's own Claude organization. Billable code execution is the exception. A request that bills a customer can't use billable code execution features, and the Claude API refuses it with a 400 error.

Send those requests as ones that your own organization pays for. Messages API requests without billable code execution can still bill the customer. If Anthropic has limited your organization to billing customers, the advice to pay yourself doesn't apply: model requests that don't bill a linked user profile are refused with `linked_billing_required`.